**Always-on or webhook-triggered? Give me the cost of each for self-hosted Claude Managed Agents workers.**

Each option for claiming work in this beta feature gives up what the other one keeps.

An always-on worker is a long-running process that polls the queue continuously. You keep that process up even when no session needs it. In return, it makes only outbound HTTPS requests, and you expose no endpoint to Anthropic.

A webhook-triggered worker is a handler that wakes on the `session.status_run_started` event and starts polling at that point. The idle poller goes away, but you have to provide a webhook endpoint that Anthropic can reach.

Tooling matters too: the `ant` CLI worker and the Python, TypeScript, and Go SDK workers all do always-on polling, whereas only the SDK workers can be webhook-triggered.